**Q: We have many repos in several languages. Did CRED have a plan for using Claude Code in that kind of setup?**

It had a plan, described as a roadmap and a vision in Anthropic's customer story on CRED, the Indian fintech platform. The roadmap included implementing repository-level knowledge indexing, which would enable the system to deeply understand and use the context of complex, multi-repository environments. CRED's ultimate vision went further: having Claude Code, Anthropic's command line coding tool, make coordinated changes across multiple repositories written in different programming languages. The aim was for developers to work end-to-end with greater efficiency and deliver larger impact across CRED's platform. Both items were plans for the future, not reported results.